**Reading text out of the runner's reply**

For a running club's Slack-style bot, the last job is posting Claude's advice on what to wear for the evening run. The Go developer pastes in a type switch from older code that looks for `anthropic.TextBlock`, which is the wrong type here.

In the Anthropic Go SDK, the beta tool runner's `RunToCompletion` returns a `*BetaMessage`, and its `Content` is a `[]BetaContentBlockUnion`. Each element is a union, a value that may hold one of several block kinds, and `AsAny()` in a type switch narrows it to the concrete one:

```go
for _, block := range message.Content {
    switch block := block.AsAny().(type) {
    case anthropic.BetaTextBlock:
        fmt.Println(block.Text)
    }
}
```

The case has to name the Beta-namespace type `anthropic.BetaTextBlock`, not the non-beta `TextBlock`. Inside it, `block.Text` holds the words to post.